**Richer input for Claude Code status lines and stop hooks**

A status line script in Claude Code can read the GitHub repo and PR (pull request) information from its JSON input, provided Claude Code has detected them. This arrived in version 2.1.145. Authors of hooks got new data in that version too: hooks that run on Stop or SubagentStop receive two additional input fields, called `background_tasks` and `session_crons`.